An in-house attorney who has just joined a software company asks what a legal tool keeps on file about her practice and whether early answers lock her in. In Anthropic's claude-for-legal repository, the product-legal plugin maintains three things: a practice profile (review framework, risk calibration and escalation matrix), a launch review archive and a marketing claims log.

It acts as product counsel by performing launch reviews, feature risk assessments and marketing claim checks, each measured against the company's risk calibration and house framework. Its outputs are drafts for attorney review, not legal conclusions.

The plugin's setup, the cold-start interview, learns how she works and writes that into a plain-text file the plugin reads every time. Nothing is locked in: the orientation tells users, "Everything you answer can be changed later."